**Q: I've used Claude for ages and I'm sure I'd notice if it invented something. Fake answers look obviously off, don't they?**

Often they don't. When an AI model makes something up, an error known as a hallucination, the wrong answer frequently looks exactly like it could be the right one. That makes hallucinations hard to anticipate and hard to catch.

There is a second problem that comes from progress itself. Hallucinations are becoming rarer, and as a result people often don't bother to check the AI's work. An invented detail from Claude or another AI assistant can then pass unnoticed, both because it looks plausible and because nobody verified it.